**Keeping a long API specification out of every skill run**

A skill author in Claude Code who has a long API specification or a big set of examples doesn't need to load it into context each time the skill is used. A skill is a directory, and only one file in it, `SKILL.md`, is required. The bulky material can go into separate files in that directory, for instance `reference.md` for API docs, `examples.md` for sample usage, or `scripts/helper.py` for a utility. These are called supporting files, and they leave `SKILL.md` holding the essentials: an overview and pointers to the rest.